`output_config` is the Claude Messages API parameter that carries the effort setting, which determines how many tokens Claude spends on a response. It takes an object with an `effort` key whose value is the level name. This Python SDK call, where `client` is an `anthropic.Anthropic()` instance and `prompt` holds the user's text, asks claude-opus-5-6 for `high` effort:

```python
client.messages.create(
    model="claude-opus-5-6",
    max_tokens=16000,
    output_config={"effort": "high"},
    messages=[{"role": "user", "content": prompt}],
)
```